**Q: What is `o-xxxxxxxxxx`? It shows up in the published CloudFormation and Terraform files for an Enterprise Frontier Safeguards (EFS) customer-held S3 bucket. Is it a variable I fill in before deploying?**

It is a stand-in for Anthropic's AWS organization ID, and it marks those files as copies for review only. Anthropic's documentation prints the CloudFormation template and the Terraform file so that you can read the full policy of each of the seven roles in the Amazon S3 setup. Don't deploy either copy: a setup made from them fails **Test setup**. The file to deploy comes from the Create in AWS step of the **Connect storage** dialog box, and your customer is the one who runs it.